Tool order matters for Claude API prompt caching, since the cached prefix runs from the first tool up to the one carrying `cache_control`. MCP tools complicate this because their order within the set isn't yours to choose. The API resolves it by picking up a marker from the entry that represents the set and landing it on the last expanded tool. In practice, put `cache_control: {"type": "ephemeral"}` on the `mcp_toolset` entry itself.